**SEP-2567's evidence on list caching**

SEP-2567, a Model Context Protocol (MCP) proposal created 2026-03-11, cites two cases showing that session-scoped lists were hard to cache. The MCP Python SDK's design issue for client-side list caching (python-sdk#2108, February 2026) left "what is the cache key — per-session or per-server-URL?" as an open question. Gateway implementers shipped per-session caching (agentgateway#1510, April 2026) specifically because they could not assume from the spec that a list stayed valid across sessions.